**Q: When does a self-hosted Managed Agents session compact its history, and can I make that happen earlier? An env var would be ideal.**

You can move the threshold, but only in the settings file. On a self-hosted Claude Managed Agents server, `compaction.triggers` has no environment variable.

The setting is keyed by model ID. For each model, it gives the context size in tokens at which a turn on that model compacts its history. Left alone, the trigger sits at about 90% of each model's context window.

Two rules constrain what you enter. The smallest allowed value is `50000` tokens, and every model you list must support compaction. The file to edit is `compose.config.yaml` on Docker Compose, or the server Helm chart's `server.config` value on Kubernetes. Restart your servers after editing.